**A correct plugin ID that comes back "not found"**

A plugin ID can be right and still fail to resolve if the organization does not have the Plugins API enabled, since the endpoints then behave as though they did not exist. That case shares status `404` with a missing resource. It is distinct from calling the API from an organization that is not Claude Enterprise, which produces a `400` reading `this endpoint is not supported for this organization type`.